The Zoom Video SDK UI Toolkit is a pre-built, low-code video chat interface powered by Zoom Video SDK. It supplies ready-to-use video components, which means a developer does not have to build the user interface from scratch. A reference on the toolkit is part of the `video-sdk` skill in the partner-built Zoom plugin, a Claude plugin for planning, building and debugging Zoom integrations that lives in Anthropic's knowledge-work-plugins repository on GitHub.